**The `external_plugins` directory in `anthropics/claude-plugins-official`**

`external_plugins`, a directory of the `anthropics/claude-plugins-official` GitHub repository, holds working Claude Code channel implementations. They contain complete server code, including pairing flows, reply tools and file attachments. A channel is an MCP server that pushes events into a Claude Code session, and a reply tool is what lets Claude send messages back through it. The directory is at https://github.com/anthropics/claude-plugins-official/tree/main/external_plugins. Channels are in research preview, and Team and Enterprise organizations must explicitly enable them.